**New rules and fast-changing context in a long Claude session**

Dozens of turns into an agentic session, a team decides that all SQL must be parameterized from here on. Placing that rule in the top-level `system` field would reprocess the entire history. A related problem arises with a session deadline, a note on freshness or news that tool availability changed: each must be authoritative, and each shifts too frequently to sit in the prompt cache's stable prefix. On supporting models, Claude Opus 5.6 among them, the Claude Messages API handles both with a mid-conversation system message appended to `messages`.